**What exact model string appears in Anthropic's batch moderation sample, and why that one?**

The Python sample for batch content moderation on the Claude API uses `claude-haiku-4-5-20251001`, a Haiku model, and the reason given is lower costs. That matches the goal of batching itself, which is to reduce spending by assessing many messages in one prompt when real-time moderation isn't necessary. With `client` as the Python SDK client and `assessment_prompt` holding the messages and unsafe categories, the request is:

```python
response = client.messages.create(
    model="claude-haiku-4-5-20251001",  # Using the Haiku model for lower costs
    max_tokens=2048,
    messages=[{"role": "user", "content": assessment_prompt}],
)
```